Store managers at a bakery chain should find the new ingredient-ordering plugin already installed, but some prefer their own method and want to get rid of it. The developer's workaround is an email asking everyone to install it by hand.

Installation settings in the Claude Enterprise Plugins API cover this for organization-owned plugins. The `installation_preference` field takes one of four values:

- `required`: the plugin is installed and members cannot remove it.
- `auto_install`: the plugin is installed and members can remove it.
- `available`: members can install it on request.
- `not_available`: the plugin is hidden.

Both of the first two values install the plugin, so removability is the only difference between them, and `auto_install` fits the bakery. The developer sets it for the whole organization or for one group with `POST /v1/organizations/plugins/{plugin_id}/installation_settings/{target}`, using an Enterprise Admin API key with the `write:plugins` scope.